Sending a customer's request to the wrong workspace on Claude Platform doesn't get it rejected for that reason. An unlinked workspace takes the request and applies whatever key, bucket and retention settings it has to the customer's data. A company whose customer keeps their own bucket under Enterprise Frontier Safeguards avoids this in production, once verification is done, by attaching the customer's user profile ID to each request and sending all of them through the linked workspace.